**Product-description generator on Claude Sonnet 4.6 got more varied after our upgrade. Related?**

We moved to Claude API version `2026-10-21` and removed a low `temperature` because it caused 400 errors.

**Answer:** Yes, that's the cause. Claude Sonnet 4.6 accepts non-default sampling values, so your lowered `temperature` was making output more consistent. On `2026-10-21` the parameter is gone, the request samples at the default of 1.0, and no other setting restores the effect.

You have two options for that request. Leave the parameter out and accept default sampling, or keep the request on `2023-06-01`, where it can still send `temperature`. Without an SDK, that means sending `anthropic-version: 2023-06-01`; earlier SDK versions send that header with every request.